**Q: I set `defaultMode` to `plan` in my project's `.claude/settings.json`. Terminal sessions start in plan mode, but the VS Code extension ignores it. Bug?**

It's expected. Setting `defaultMode` to `plan` in `.claude/settings.json` is the correct way to make plan mode the default for a project's Claude Code terminal sessions. Plan mode has Claude research and propose changes before starting the work.

Conversations that the Claude Code VS Code extension starts don't consult project settings when choosing their starting permission mode. For those, set `claudeCode.initialPermissionMode` to `plan` in your VS Code user or remote settings. If you work in both places, use both: `defaultMode` in the project file for terminal sessions, and `claudeCode.initialPermissionMode` in VS Code for extension conversations.